`"@./CLAUDE.md"` is an `@` followed by a file path. Used as the content in the `--message` argument of `ant messages count-tokens`, it makes the `ant` CLI count the Claude tokens of that file. The Anthropic Python SDK reaches the same result differently: the code reads the file with `open("CLAUDE.md").read()` and passes the text as the message `content`.

```sh
ant messages count-tokens --model claude-opus-5-6 \
  --message '{role: user, content: "@./CLAUDE.md"}' \
  --transform input_tokens -r
```